An elevator maintenance company hosts its own login server in its data center, unreachable from outside. Its developer has an MCP server for service tickets behind a Claude Enterprise MCP tunnel and is about to ask an Owner to add the connector in the usual way.

He should first classify the login server, which is the OAuth authorization server. The check applies when it's inside your network, and also when its source-IP allowlist blocks Anthropic. Two cases replace the standard add-connector steps:

- **It has no route on the tunnel:** set up OAuth sign-in instead.
- **It has a route but no split metadata:** set the **Tunnel OAuth configuration** instead, the option that the standard steps leave off.

The remaining case, a route plus split metadata, keeps the standard steps. It first requires that `authorization_servers` in the MCP server's `/.well-known/oauth-protected-resource` lists that route's hostname.